**Q: Out of architectural curiosity: is a `role: "system"` message in the middle of `messages` some kind of server-side object that Anthropic saves, like session state?**

No saved object is involved. Mid-conversation system messages are a request-shape capability of Claude's Messages API: on supported models, the request can carry a system instruction inside the `messages` array, at the point where the instruction starts to apply. These messages flow through the standard inference path, and nothing is stored server-side after the response. The feature is eligible for zero data retention, with the caveat that restrictions apply to Covered Models.